Preparing a cost forecast for a help-center article generator, a developer is about to assume each uncapped consultation of the planning model produces 4,200 to 5,900 tokens, copying Anthropic's benchmark. The product uses the advisor tool (beta, type `advisor_20260301`) on the Claude Messages API, with an executor model consulting a higher-intelligence advisor model.

Those figures come from hard reasoning tasks, which draw much longer advice than lighter workloads, where 1,400 to 1,800 tokens is typical. The benchmark for the tool definition's `max_tokens` is meant for estimating the savings ratio (roughly 7x at 2048, roughly 10x at 1024), and it is no universal baseline. With n = 40 per configuration, accuracy differences among the settings fell within noise. The developer should test caps on the article generator's own tasks, reading `output_tokens` from the `advisor_message` entries in `usage.iterations`.